**The proxy in our MCP tunnel stack (Claude Enterprise) logs `refused inner TLS handshake`. I was going to start regenerating certificates. Is that the right first move?**

Check the tunnel domain instead. The log line carries a `tunnel_domain` value. Compare it with what the tunnel's page shows in claude.ai, which an Owner opens from **Organization settings > Tunnels**. If the two differ, follow the procedure to correct the wrong tunnel domain or ID.

You may be thinking of the similar message `tls handshake failed`. When that one repeats for each request, Anthropic is rejecting the proxy's certificate, and it has its own set of causes to check.